**`principal_type` and `principal_id` on capability grant activities**

`principal_type` and `principal_id` appear on the `org_capability_grant_added` and `org_capability_grant_removed` activities from the Claude API's `GET /v1/compliance/activities`, and together they identify what a capability grant was added to or removed from. `principal_type` is `workspace`, `rbac_role`, `aws_account`, `google_cloud_project` or `unspecified`, and values may be added over time. `principal_id` is a string holding the tagged ID of a workspace or role, an AWS account ID, or a Google Cloud project number.